**Q: Claude Platform OAuth is just a "log in with Claude" button, right?**

Login is only part of it. Claude Platform OAuth, which is in beta, powers features such as these two:

- **Signing in with Claude** covers identity. Your users can create an account in your product, and log in later, using their Claude account.
- **Linked billing** covers payment. Your customers pay for the Claude usage that happens inside your product, and the charge goes through their own Claude organization.

If you only want easier sign-up and login, choose Signing in with Claude. If you want each customer's Claude organization to cover the Claude usage in your product, Linked billing is the feature to build.